A startup sells two coding products on Claude Sonnet 5. One is a background bot that takes a ticket, works alone and opens a pull request. The other is an editor sidebar where a developer chats back and forth for an hour. The team plans to measure token spend on the bot and reuse that number as the budget for the sidebar.

That shortcut is unreliable, because on Claude Sonnet 5 both token usage and behavior can differ between these two kinds of agent. The bot is an autonomous, asynchronous coding agent with a single user turn: one message starts it and no person steps in afterward. The sidebar is an interactive, synchronous coding agent with multiple user turns. Since results from one style may not carry over to the other, the team should measure and tune each product separately.